At a subtitling studio, an agent sometimes has to operate a desktop video program. To save context, the developer plans to keep one of the screen-control tools always loaded and let the others arrive later.

That split isn't possible with the computer use toolset, `computer_toolset_20260801`, on the Claude API, and the browser use toolset, `browser_toolset_20260801`, works the same way. A toolset defers and expands as a unit. The `defer_loading` setting, which holds tools out of context until a search finds them, is set for each member inside the entry's `configs` object, yet it must resolve to one value across all enabled members. Setting it on the entry itself gets the request rejected.

He can leave every enabled member loaded or defer them all. If they are deferred, discovery through the tool search tool (Claude 4.5 and later models) loads every enabled member at once.